**No model left to try: reading the final response**

Imagine `claude-fable-5-2` declines a request, the Claude API passes it to the configured fallback `claude-opus-4-8`, and that model declines too. Server-side refusal fallbacks (the beta `fallbacks` parameter) have then been used up without producing an answer. The sign of this outcome is `stop_reason: "refusal"` on the final response, which means the entire chain refused. The accompanying `stop_details` object holds structured information about the refusal:

```python
if response.stop_reason == "refusal" and response.stop_details:
    print(response.stop_details.category)
    print(response.stop_details.explanation)
```